The research group at a weather forecasting startup creates new prototype repositories almost weekly. Each time, someone has to extend the set of repositories that Claude can use from Slack, and the chore is often forgotten.

An `owner/*` entry in a Claude Tag Bundle removes the chore. A Bundle gives Claude access to GitHub repositories wherever it is attached in Slack, and its lists can be managed through the Claude Tag API (beta, Claude Enterprise organizations only). Consider this write access list:

```json
["acme-labs/*", "acme/api"]
```

The entry `acme-labs/*` covers every repository that Claude's GitHub App reaches in the `acme-labs` GitHub organization, including repositories it reaches later. The entry `acme/api` names a single repository.

With the prototypes kept in `acme-labs`, each new one is covered once the GitHub App reaches it, with no edit to the Bundle.